# The two tool filters for Claude Code subagents

A Claude Code subagent starts from the built-in tools and MCP tools available in the main conversation, and two filters then narrow that set. Forks are the exception: they skip both filters and receive their parent conversation's exact tool pool.

## First filter: every non-fork subagent

These tools are removed even when the definition's `tools` field lists them: `AskUserQuestion`, `CodeHost`, `EndConversation`, `EnterPlanMode`, `propose_skills`, `ScheduleWakeup`, `WaitForMcpServers` and `Workflow`. `EndConversation` can end only the main conversation.

Two more tools are removed conditionally, with the same conditions in the foreground and the background:

- `Agent`, the tool that spawns subagents, goes away when the subagent is at the depth limit. A fork at that limit still lists the tool, but a call returns an error and spawns nothing.
- `ExitPlanMode` goes away unless the subagent's `permissionMode` is `plan`.

## Second filter: background subagents

Subagents run in the background by default, so this filter is the usual case. It reduces built-in tools only. A background subagent retains all MCP tools, plus `SubagentHandback` if it reports through that tool, and these built-ins:

`Read`, `Grep`, `Glob`, `LSP`, `Bash`, `PowerShell`, `Edit`, `Write`, `NotebookEdit`, `WebFetch`, `WebSearch`, `TodoWrite`, `Skill`, `ToolSearch`, `EnterWorktree`, `ExitWorktree`, `Monitor`, `TaskStop`, `SendMessage`, `Artifact`, `ListPlugins`, `ListSkills`, `SearchPlugins`, `SearchSkills` and `REPL`.

`LSP` depends on the version: before Claude Code v2.1.280, background subagents couldn't use it.